**Q: I keep seeing a Claude Code article about API integrations mentioned. What's its main point?**

Anthropic published "How to integrate APIs seamlessly" on October 27, 2025, filed under the Claude Code product. Its argument was that teams should move from reactive debugging to systematic integration planning. The article described the usual pattern as writing the implementation, shipping it to production, and retrofitting error handling after failures appear. It proposed handling authentication, rate limits and edge cases before they break production. Anthropic acknowledged that traditional approaches work, but said they demand extensive trial-and-error cycles to uncover failure modes that could have been anticipated during planning.